**When I create an OpenTelemetry destination, I give it a name and URLs. Does our customer-managed key wrap that config like it does tool configuration?**

No, the two differ. On Claude Platform, a customer-managed encryption key (CMEK) encrypts MCP and tool configuration, but OpenTelemetry destination settings are encrypted with Anthropic's key. That applies to the destination's name, its endpoint URLs, and its request headers. The header values carry an additional property: they are write-only, so API responses never return them. OpenTelemetry destinations remain available with CMEK, and the telemetry network traffic itself is also kept under Anthropic's key.